# Decision guide: which Inference hooks checks to turn on

Inference hooks run on Anthropic's servers, between the moment a request leaves the client and the moment the model runs. For a Claude Enterprise organization, this means uniform coverage of governed requests in all its Claude products and no software to roll out to user devices. The choices that remain are about what your AI security server, the HTTPS service that returns allow or deny verdicts, is asked to judge.

**You want a say before Claude's tools run.**
Enable **Validate tool calls** and keep **Check prompts and tool calls** on, since the `tool_call` event needs both. The event fires whenever a response from Claude includes tool calls, before the first one executes. Plan for all-or-nothing decisions: a single verdict applies to every call in that response.

**You want to judge uploads before they are saved.**
Turn on **Check files**. The `file` event then fires for each file a file check covers, ahead of storage, and a refused upload is not stored. Note the limits: file checks are in beta, and though they also run on Anthropic's servers, they apply to only some uploads on claude.ai.

**Metadata and sensitivity labels are enough for your file rules.**
Leave **Send file content** off. The file frame, which is the payload for a `file` event, already carries both.

**Your rules must read the file itself.**
An Owner has to switch on **Send file content**, after which the frame holds the whole file.

In both file configurations, the file check discards the file and its frame once the verdict is in, and file names, labels and content are absent from the check's own records.